A freelance journalist named Devon had a habit: before asking Claude about recent events, he flipped the switch that let it look things up online. One morning his Max account looks different. The "Chat" and "Cowork" options have left the message box, the switch is missing too, and he wonders whether Claude has lost its access to the internet.

Nothing has been lost. Devon's account now has the new Claude experience, which merges Claude Cowork and chat, and this version has no web search toggle. Claude searches the web on its own when a search helps with the request, so Devon types his question and skips the extra step. The merged experience is rolling out in stages on Pro, Max, and Ultra plans, and on Team and Enterprise plans it appears where Chat and Cowork unified is turned on.